A sales manager is about to send a price to a customer for parts that get coated by a subcontractor. He wonders whether the document will show who does the coating and what the shop pays for it.

Under the Claude for Manufacturing plugin, it will not. When an awarded supplier bid flows from the `supplier-quote-request` skill into the `quote-build` skill as an outside-processing line, the rule is that "The supplier's name and price stay internal"; the customer quote carries the finished-part price only. Take the plugin's sample line, which lists Example Finishing at 3.10 USD at 50 and 2.20 USD at 200 for black oxide. `quote-build` cites that line on the internal sheet. The customer's copy shows neither the name Example Finishing nor those unit prices, only the price of the finished part.